The `ExtraFields` map, reached as `message.JSON.ExtraFields`, holds the Claude API response properties that an Anthropic Go SDK response struct doesn't define. Its type is `map[string]respjson.Field`, with the property name as the key. Here `message` stands for a response struct, for example what `client.Messages.New()` returns. Calling `.Raw()` on an entry gives that property's raw JSON as a string:

```go
raw := message.JSON.ExtraFields["my_field"].Raw()
```